Spara's plugin in the Claude Marketplace has tools beyond those named for agents, channels, leads, conversations and data fields. These seven are `analyze`, `askQuestion`, `getPage`, `searchDocumentation`, `list_product_demo_features`, `list_voices` and `submit_feedback`. Three of them, `askQuestion`, `getPage` and `searchDocumentation`, are written in camelCase, which differs from the underscore style of names such as `list_voices`.